Upgrading can reduce spend: when a Claude API application uses a model one or two generations behind the current one in the same tier, moving up is among the available cost levers, with cost judged per completed task rather than per token. Spotting that gap is part of reading the request code. The same pass writes down the model in use, the `effort` level, and whether anyone ever compared alternatives for either against an eval. Together these make up the model and effort item of a code-based cost profile.